**Design note: the three things learners build in AI Fluency for Scientists**

The Claude Academy course AI Fluency for Scientists (beta) has its learners build a workspace, an agent and a benchmark.

**The workspace.** This is a place where Claude already knows the learner's research, so the scientist stops explaining it. The reasoning appears in the part named "Give AI the context and goals it needs": without context about the work, AIs tend to give generic answers. That part covers what an AI needs to know and how the context can persist between sessions. Its result is an AI familiar with the learner's research, methods and goals, plus five experiments to try.

**The agent.** It finds the new papers in the learner's field and delivers a report every week.

**The benchmark.** A benchmark here is a repeatable way to measure whether AI is improving at the tasks that the scientist cares about, and the course's version has five tasks. The part named "Set benchmarks for the progress that matters to you" starts from two observations: new models come out often, and their public scores say little about any one person's work. A personal benchmark answers the narrower question, so that when a model is released the scientist can tell in minutes whether it is better at that scientist's work.

The benchmark part includes a second step besides measurement. Learners decide in advance what they will do when the results show that AI has become better at their tasks.